**Am I right that Claude Security writes its own threat model and that we're allowed to change it?**

Yes, both parts are correct. In the version Anthropic released on October 21, 2026, Claude Security generates a threat model from a project's code, and your team can review and edit it. The threat model has a practical effect on results: subsequent scans use it to decide what is worth flagging. The severity rating on each finding is also judged against the project's threat model, so the document your team reviews and edits is the same one that Claude Security's later scans and ratings draw on.